**`Targets.Update` on a Claude Tag bundle: am I missing something?**

*I wrote update code for bundle credentials and domains in the Anthropic Go SDK and figured targets would work identically. I can't find the method, though.*

Targets are the exception among those three. The beta resource `client.Beta.Organization.ClaudeTag.Bundles.Targets` lists four methods, `New`, `Get`, `List` and `Delete`, and `Update` is not one of them. `Credentials` and `Domains`, which also sit under `client.Beta.Organization.ClaudeTag.Bundles`, each list the full five:

```text
Credentials  New  Get  Update  List  Delete
Domains      New  Get  Update  List  Delete
Targets      New  Get          List  Delete
```

If you share code across these three resources, keep the update step out of the part that handles targets.